The Claude Messages API, which offers direct model prompting access, is available with stable status on each of these seven platforms:

- Claude API
- Claude Platform on AWS
- Amazon Bedrock
- Amazon Bedrock (bedrock-runtime)
- Claude Models on Google Cloud (Anthropic managed)
- Claude Models on Google Cloud (Google managed)
- Microsoft Foundry